The verify query `DIR/r3_verify.md`, written into the run directory DIR by the `/math-proof:siege` skill of the math-proof Claude Code plugin, asks for a step-by-step check of the draft proof. For every inequality, interchange, cited result and "it follows that", the checker must decide whether it actually follows as written. The query also requests a list of every error or gap in order of severity, and an explicit statement of whether the main claim is proved.